The Content Mapping Reference, part of the pitch-deck skill in the Pitch Agent plugin of Anthropic's anthropics/financial-services repository, addresses market sizing/TAM (total addressable market) slides built on multiple sources. Because those sources may give different estimates, it maps each one to its own table row. It also calls for a consensus/summary row, and the consensus figures must be calculated from the individual sources, not simply copied from one of them.